**`content_scan.status` as a polling signal**

`content_scan.status` tells a client of the Claude Enterprise Plugins API whether a plugin version's content scan is still running. Fetch the version to see it:

```
GET /v1/organizations/plugins/{plugin_id}/versions/{version}
```

When `content_scan` is not `null`, repeat the request every 30 seconds until the status is something other than `processing`. A `null` value means the version was not scanned, so there is nothing to poll. Most scans finish in about 1–2 minutes. The API imposes no time limit, so the client should set its own cutoff, such as 15 minutes.